**Making a new RBAC group and enumerating existing ones**

To see the role-based access control (RBAC) groups in an organization, send a `GET` to `/v1/organizations/rbac_groups`, which results in a `Page<RbacGroup>`. To make a new group, send a `POST` to that same path, which results in one `RbacGroup`. Rust programs using the Anthropic Rust SDK do this by awaiting `list` with `RbacGroupListParams` or `create` with `RbacGroupCreateParams`, both on `client.organization().rbac_groups()`.

```rust
// params: RbacGroupCreateParams -> RbacGroup
client.organization().rbac_groups().create(params).await;
```